Which Fable release first let developers vary `effort` from one message to the next? The same one that added content provenance, `clear_at` system messages scoped to a turn, and `thinking.display: "updates"` for progress updates: Claude Fable 5.1. Its ID, `claude-fable-5-1`, can still be selected, but the model has no Priority Tier, and new projects should prefer its successor, `claude-fable-5-2`.